One kind of work per role is how Anthropic's access is organized when Enterprise Frontier Safeguards (beta) keeps Sealed Safety Data in your own Amazon S3 bucket. There are seven IAM roles, and you can spot them in your AWS account by name. Each begins with `anthropic-efs-`, continues with 20 characters specific to the setup (the `RoleDigest`), and closes with a label for the job: `review`, `transcripts`, `verify`, `media-erasure`, `maintenance`, `read` or `ingest`.